Database tables, together with their columns, queries and records, are covered by four tools that a Claude plugin lists for use with Vani. The table has `createDatabaseTable`, the column has `createDatabaseTableColumn`, the query has `createDatabaseTableQuery`, and the record has `createDatabaseTableRecord`. The plugin offering this group of database tools is Vani by Zoho, found in the Claude marketplace at claude.com/marketplace/plugins/vani.